Gardeners photograph a wilting leaf, open a plant-care app and wait for advice. The same company also wants to regenerate care notes for its older plant profiles and to re-score its test questions after each prompt change. The developer wonders whether all three jobs can go through the half-price route on the Claude API.

Two of them can. Batch processing takes 50% off every token and suits work that nobody is waiting on: backfills like the profile rewrite, evaluation runs like the re-scoring, and scheduled jobs. The leaf diagnosis should stay a synchronous request. Batch results are delivered asynchronously within 24 hours, and that window is an expiry, not an SLA (a service-level agreement promising a delivery time). A gardener holding a phone cannot be served on those terms, so the developer batches the two background jobs and leaves the live advice unchanged.